On her first Monday, a new operations coordinator asks two questions: "Where does the office move stand?" and "What is our rule for booking travel?" Both searches return material that is several weeks old. Does the age count against both answers equally?

It does not. The knowledge-synthesis skill in Anthropic's enterprise-search plugin uses freshness, how recent a result is, to assess confidence, and it ties the weight of freshness to the type of query. For status queries, Claude is told to weight freshness heavily. For policy or factual queries, freshness matters less.

Her first question asks about status, so the age of the results weighs heavily on how confident the answer can be. Her second asks about policy, so the same age has a smaller effect. Freshness is one of two things the skill assesses for confidence, and authority is the other.